Claude Haiku 5.5 answers with a 400 error when a request contains any of the following:

- `budget_tokens`, the manual extended thinking setting
- sampling parameters set to non-default values
- assistant prefill, meaning the request writes the start of the assistant's reply

Each one is a breaking change for code written for Claude Haiku 4.5. The sampling rule is stricter on API version `2026-10-21`, where Claude Haiku 5.5 rejects sampling parameters at any value, default values included.